**Q: New to this. I get that Claude should have less to read if I want quicker first tokens, but is deleting text my only option?**

Deleting is one of three approaches on the Claude API.

1. **Trim it.** Remove the parts of the prompt that the task doesn't use.
2. **Defer it.** Load content only when it is needed. Tool search does this for tool definitions, and skills do it for instructions.
3. **Make access efficient.** Return only the data the task needs, for example through a tool that fetches one page of a long document, or code execution that queries a tabular file in a sandbox.

All three target time to first token, which grows with every uncached input token. Any of them can add a call or tokens elsewhere, so test each on your eval of representative tasks.